**Logging note: sign-in failures that your callback never sees**

A dashboard fed only by the redirect URI handler undercounts failures in signing in with Claude, a Beta Service whose behavior can change. Some failures reach the handler, some arrive as a direct response to a backend call, and some leave the person on an error page.

**No redirect at all.** A standard authorization request ends on an error page in two cases. One is a missing or invalid parameter, which is a bug to fix in the app's code. The other is a scope that isn't allowed for the app. Since nothing comes back to the callback, log each authorization request when it starts and watch for ones that never return.

**A direct error response.** The same disallowed scope looks different when the app uses a pushed authorization request (PAR), which sends the request to `https://auth.claude.com/v1/oauth/par` first. The PAR endpoint and the token endpoint both answer with `invalid_scope`. The cure matches the error page case: enable the scope on the app's **Permissions** tab, or stop asking for it.

**An error on the redirect.** `access_denied` does reach the callback, but labeling the metric "user declined" would be wrong. The code also appears when the person can't approve the request. Some people can't approve any sign-in request. One example is someone who belongs only to Claude Enterprise organizations, where one of those organizations has verified their email domain. A neutral label such as "not completed" fits both causes.

The screen shown for `access_denied` should be equally neutral: tell the person that the sign-in didn't complete, avoid implying that they refused, and offer a different way to log in.